A developer tuning a contract clause finder on the Claude API has a small eval and cares about a high percentile of the wait. She would like to hide some tasks away and confirm her winners on unseen material, but splitting would leave two thin piles.

A measured latency search, which weighs many changes on an eval, ends with a final re-run of the chosen results, and that re-run supplies the reported numbers. Tasks are set aside for it on one condition: both sets, the search tasks and the held-back ones, must keep enough tasks for the chosen percentile. Her eval is too small for that. The final re-run is then a fresh pass over the same tasks, and her report states this. She settles the question along with the decision rules, before comparing anything.